`HTTPS_PROXY` doesn't apply to Git traffic on a self-hosted Claude Managed Agents server. The server relays Git traffic for its sessions by connecting straight to the Git host. As a result, your network has to allow a connection from the server to each Git host that agents clone from or push to.